Three claude.ai projects can produce two report totals. Market analysis (`team` `research`) and Contract review (`team` `legal`) both have `cost_code` `CC-4410`, and Hiring plans (`team` `people`) has `cost_code` `CC-2075`. Grouping by `cost_code` adds the first two projects' usage and cost together under `CC-4410` and puts Hiring plans under `CC-2075`. Each project holds two labels, one value for each category or tag key. These labels are Claude Enterprise project tags, which are in beta.